Request validation applies in full to a manual refusal retry on the Claude API. When your code resends a declined request (`stop_reason: "refusal"`) to a second model, that model validates it as usual. The settings in the request therefore have to fit the second model. A retry that moves from `claude-haiku-5-5` to `claude-sonnet-5-5`, for example, needs settings that fit `claude-sonnet-5-5`.